# Worked example: shipping a bug fix in anthropic-sdk-typescript

Suppose a contributor to the anthropics/anthropic-sdk-typescript repository changes hand-written code so that a socket closes on timeout. The steps below follow the repository's contributor guide, `CLAUDE.md`, and assume that `.version-manifest.json` exists.

**The test.** Closing the socket is a behavior change, so it comes with a test that fails before the change and passes after it. The test goes through the public API with HTTP mocked. It lives in a hand-written file, because the generated tests for API methods only check shapes against the mock server. Had the fix altered how a request is shaped, the test would assert on the wire request: method, path, headers and body.

**The changelog entry.** With the manifest present, CI fails a PR that has neither an entry nor the `skip-changelog` label. An entry is a new file, under any name, in `.changelog/`. The contributor creates `.changelog/close-socket.md`, whose first line is a Conventional Commits subject:

```
fix(client): close the socket on timeout
```

Migration notes or other details may follow after a blank line, in any Markdown. A footer in that body has no effect, and only a `!` marks an entry as breaking. `CHANGELOG.md` is left alone, since release automation moves the entry there.

**The type.** `fix` is allowed, as are `feat`, `perf`, `revert`, `chore`, `docs`, `style`, `refactor` and `build`. The hidden commit types `test` and `ci` make CI fail the PR. Any change users will notice, such as a different error type or rejection of input that used to be accepted, gets a note even when it fixes a bug.

**Several packages.** If the manifest lists more than one package, each has its own `CHANGELOG.md` and `.changelog/`, and the contributor adds an entry to every package touched. A package whose `.changelog/` holds no file is left out of a release.